**No browser or a `localhost` error when signing in to Claude Code in a container**

After you run `claude` in a development container (dev container) and use the Anthropic sign-in, two things can go wrong: the browser never opens, or it completes the sign-in and ends on a `localhost` connection error. The same manual route resolves both cases, and it finishes with pasting a code from the browser into the terminal's paste prompt. To obtain that code, sign in through your own browser at the address printed just above the prompt, which is the login URL.